**I'd like to leave notes for my teammates in CLAUDE.md, but I've always avoided it because every word costs context. Is that still true for comments?**

Block-level HTML comments are free in that sense. Claude Code strips them from CLAUDE.md files before injecting the content into Claude's context, so notes for human maintainers consume no context tokens:

```markdown
<!-- maintainer notes -->
- Run `npm test` before committing
```

Two exceptions matter. A comment placed inside a code block is preserved, so it does reach the context. And the stripping affects only the injected content: when the CLAUDE.md file is opened directly with the Read tool, the comments remain visible.